A field line in a flexible `to_json` extraction prompt describes one piece of data that Claude on Amazon Bedrock should pass to `to_json`, the generic tool that accepts any object structure. Each line has three parts: the field's name, its type, and a comment explaining what it holds.

```
"topics": List[str] # List of topics mentioned in the article
```

In this line the name is `"topics"`, the type is `List[str]`, and the text after `#` is the description.